A server values file with no `server.trustedCA.configMapName` calls for two actions when self-hosted Claude Managed Agents on Kubernetes must trust your own certificate authority for a Model Context Protocol (MCP) host. Set the value to `cma-trusted-ca`, and create a ConfigMap of that name in the `cma-server` namespace from the authority's certificate, `ca.pem`. An install that already names a ConfigMap skips creation and adds the certificate to the existing one's `ca.pem`. This command does the creating:

```bash
kubectl -n cma-server create configmap cma-trusted-ca --from-file=ca.pem
```